Three requests get a brief and a kickoff deck out of Claude Cowork in one message. First, ask Claude to turn the strategy notes into "a formatted campaign brief" listing objective, audience, key message, channel plan, timeline, and success metrics. Second, ask it to "build a short deck from the brief" for walking the team through at kickoff. Third, tell it to keep the voice "consistent with our brand guidelines." Together these make up the prompt that Claude Academy suggests in "Build a campaign brief."